# Test plan for a tool loop that uses Claude API async tools

This plan covers an application on a model that supports async tools, with the wait tool (`wait_20261101`) in `tools`. A running call is a custom tool call answered with `"status": "running"`. To hold a wait call is to leave Claude's `wait` call unanswered for a time.

**Case 1: `wait` with nothing running.** Claude can make this call in any response. Expect an immediate answer, since no result can arrive.

**Case 2: forced tool use.** Where forcing is allowed, `tool_choice` of `any` can select the wait tool and `tool_choice` of `tool` can name it. Expect the loop to handle both.

**Case 3: `wait` beside another call.** Try a custom tool call, then a server tool call and an MCP connector call with no result. Expect no hold in any of them, because one message answers all calls of a response and the other tool's first result would be delayed.

**Case 4: `wait` alone with a call running.** Expect a hold that ends at the earliest of three events: a result to send, a user message, or the time limit.

**Case 5: a long hold.** A hold longer than the prompt cache's lifetime loses the cache. Confirm that the configured limit accounts for this.

**Case 6: a payment call before approval.** During a running call, Claude can request a risky tool before its check has passed. Expect the application's own code to block it.

**Case 7: a user message while Claude calls other tools.** Anthropic's recommended reply instruction goes in a wait answer, and here none exists, so Claude's reply often doesn't reach the application. Expect a message that can wait to be queued until Claude calls only `wait` or ends its turn.

**Case 8: display.** Confirm that the interface doesn't depend on a `text` block before `wait`, because Claude's text there doesn't always arrive as one.